Get Plugin Marketplace (`GET /v1/organizations/plugin_marketplaces/{marketplace_id}`), a Plugins API endpoint of the Claude API for Claude Enterprise organizations, accepts two kinds of credential. The first is an Admin API key carrying either the `read:plugins` scope or the `read:org_audit` scope. The second is a Compliance Access Key carrying `read:compliance_org_data`, and that scope works only while the Compliance API is enabled.